**Q: I run IT at a pharma company. How does Anthropic's life sciences readiness index describe data and technical maturity?**

The Life Sciences AI Adoption Index in Anthropic's Enterprise AI Transformation Guide for Life Sciences scores these as two dimensions. Data infrastructure starts at siloed lab, clinical and manufacturing systems with manual data entry (1–2), moves to a centralized data warehouse with basic governance and lineage tracking (3–4), and peaks at a modern platform with automated pipelines from bench to submission (5–6). Technical capabilities begin with legacy LIMS (laboratory information management systems) and ERP (enterprise resource planning) with limited cloud adoption. The middle level is hybrid cloud, basic DevOps and some API integrations. The top level is cloud-native, with a strong engineering team and real-time data access.